**Linking to claims and ending the tree in html-plan**

To point a reader at a particular claim in an html-plan plan, the author gives that `doc-claim` element an `id` and writes an ordinary anchor to it. The target may still be closed when the link is followed; the page then opens the path down to it.

```html
<a href="#id">…</a>
```

The tree's final two branches carry no number. An author of an html-plan page marks them on `doc-claim` too, one with `aux="shared"` and the other with `aux="scope"`.